**How Claude Security plugin usage is counted**

The Claude Security plugin for Claude Code counts usage in two ways, depending on which of its beta features runs. Each run of triage or of attack surface analysis counts toward the user's own usage. Pull request review, which runs as a job in GitHub Actions, counts toward the account that owns the job's credential.